A recipe app rewrites ingredient lists for different diets using Claude Sonnet 5 through the Claude API. The founder wants faster responses and a smaller bill, would accept a little less capability in exchange, and has been trimming words from the prompt to get there.

The effort parameter is made for this trade. It tunes Claude's intelligence against the tokens it spends, giving up capability in return for more speed and lower cost. On Claude Sonnet 5 the default effort is `high`, unchanged from Claude Sonnet 4.6, and that level balances token usage and intelligence for most use cases. An app that has never set effort is therefore running at `high`.

The founder can experiment with other levels. `medium` fits cost-sensitive use cases that need to reduce token usage while trading off intelligence, so it is a natural one to test.